During a workshop, a facilitator notices that his team's shared sticky-note app works well while everyone is together on Zoom, but once he splits people into small groups, the groups no longer see the main board. He asks the app's developer whether something broke.

The developer explains how participants are grouped. The Zoom plugin's Collaborative Apps guide, in Anthropic's knowledge-work-plugins repository, uses the value from `zoomSdk.getMeetingUUID()` as the room identifier for state synchronization:

```javascript
const { meetingUUID } = await zoomSdk.getMeetingUUID();
// Same UUID for all participants in the same meeting/room
// Different UUID in breakout rooms
```

It works as a room ID because every participant in the same meeting or room receives the same UUID. Breakout rooms have a different UUID, so an app keyed on this value puts them in a different sync room. For cross-room state sync, the guide lists a separate Breakout Rooms guide.